For Claude to analyse someone's training, sleep and heart rate variability (HRV), and to deliver workouts directly to that person's watch, it needs a link to the apps holding the data. One Claude marketplace plugin is built for this job: athletedata, whose listing says it links Garmin, WHOOP, Oura, Apple Health and 40+ apps.